**Five misconceptions about Claude search results**

Search results are Claude API content blocks of type `search_result` that carry your retrieved content so Claude can cite it. Newcomers tend to arrive with these beliefs.

*"Only web pages qualify."* The `source` field needs a stable string and nothing more. A URL fits, and a document that was never published can use an internal identifier such as `kb://article-1234`. Pair it with a `title` that describes the result.

*"I can include the diagram from the page."* A search result holds text alone. Each entry in `content` must have `type` `"text"` and a non-empty `text` string; images and other media aren't supported there.

*"Enabled citations survive any output format."* A prompt that requests only JSON might produce a response with few or no citations. This warning covers the supported models, claude-sonnet-5-6 among them, and setting `"citations": {"enabled": true}` does not remove it.

*"Managed Agents works just like the Messages API."* The Messages API takes `search_result` blocks in a tool result or directly in a user message. Managed Agents takes them in tool results only. There you set `citations.enabled` to `true` on every block, and you will find no citations in `agent.message` events.

*"It's an experimental feature limited to one platform."* Search results are stable on Microsoft Foundry, Claude Platform on AWS, Amazon Bedrock, Amazon Bedrock (bedrock-runtime), the Claude API, and Claude Models on Google Cloud, whether Google managed or Anthropic managed. The feature is also eligible for zero data retention (ZDR), with restrictions for Covered Models.